`BetaClaudeTagSlackChannel` is the object in a 200 response from Set Up Slack Channel (`POST /v1/organizations/claude_tag/slack_channels`) in the beta Claude Tag API. It has `type: "slack_channel"` along with `id`, `created_at`, `updated_at`, `settings`, `slack` and `sources`. The `slack` field contains Slack's `channel_id` and `workspace_id`. Within `sources`, which says where each setting's value comes from, a value supplied by the channel itself looks like this:

```json
{
  "slack_channel_id": "slack_channel_id",
  "type": "slack_channel"
}
```